At two in the afternoon, a systems administrator named Farid rolls out a file that governs which external tool servers his engineers' Claude Code sessions load. Many engineers have had sessions open since morning, and he needs to know whether the rollout has reached them.

The file is `managed-mcp.json`, which an administrator adds to manage MCP servers. Claude Code 2.1.326 changed what happens when it is added mid-session: it may apply at the next check. "May" is the operative word, and open sessions have to be restarted for the file to apply in full. Farid therefore asks everyone to restart their open sessions.

Engineers who notice servers disappearing before they restart get an explanation: the same release added a message saying why MCP servers stop loading when an administrator adds `managed-mcp.json` during a session.